A price-tracking agent for camera gear keeps its default request settings in a config file, and `context_management` is one of them. The developer wants a "condense this session now" button and intends to add one more field on top of those defaults.

The button maps to on-demand compaction on the Claude API (beta `compact-2026-09-04`): a request with `"compaction": {"type": "summarize"}` that returns a signed summary block. That field must not be sent in the same request as `context_management`, so the default has to come out of this call. In Python:

```python
body = dict(defaults, messages=already_sent_messages)
body.pop("context_management", None)
body["compaction"] = {"type": "summarize"}
```

The request otherwise uses the conversation's model and its `system`, `tools` and `thinking` settings, sends the beta header, and needs a `max_tokens` large enough for a summary.